Somewhere between `staging`, `stage` and `stg` is the name Renée gave a sign-in for her theater ticketing assistant. She calls the Claude API through the `ant` CLI, which stores every sign-in under a named profile, and guessing has consequences. With the latest version of `ant`, unless a key or token is piped to the command, API requests fail when `--profile` names a profile that doesn't exist. With `ant auth login --profile`, a name that doesn't exist creates a new profile.

She can see the real names with one command that takes no arguments:

```bash
ant profile list
```

Once she spots the right one, she can inspect it or use it for a single command:

```bash
ant profile get --profile staging
ant --profile staging models list
```